**Financial Services Interest Group (FSIG)**

The Financial Services Interest Group, abbreviated FSIG, is an Interest Group in the Model Context Protocol (MCP) community. It brings together participants from regulated financial institutions. Its mission has three parts: identifying MCP adoption and interoperability problems that those institutions share, exchanging experience from implementing MCP, and connecting the needs it finds to capabilities the protocol already has and to work underway elsewhere in the MCP community.